**Uploading a Plugin version without a beta header**

A script that uploads a new Plugin version through the Claude API can leave out the beta header entirely. The Plugins API, offered to Claude Enterprise organizations only (not Claude Console organizations, and not those with HIPAA readiness enabled), still accepts `anthropic-beta: ce-plugins-2026-09-01` but does not demand it. Dropping it brings one obligation: the request must then state an API version. This Create Plugin Version call meets that rule with `anthropic-version: 2026-10-21`:

```bash
curl https://api.anthropic.com/v1/organizations/plugins/$PLUGIN_ID/versions \
    -H 'Content-Type: multipart/form-data' \
    -H 'anthropic-version: 2026-10-21' \
    -H "Authorization: Bearer $ANTHROPIC_API_KEY" \
    -F 'files[]=@/path/to/file'
```